# Briefing: Access Limits in the Managed Agents MCP Server Quickstart

**Subject:** the TypeScript MCP server for Claude Managed Agents, found at `managed-agents/mcp-server-typescript` in anthropics/claude-quickstarts.

**Background.** The project's README calls this server "the remote-control shape": it drives every agent that the server's credentials can reach through the raw session primitives. The project's CLAUDE.md describes several limits on that reach.

**Before deployment.** The server can be exposed to claude.ai over HTTP as a custom connector. For that path, CLAUDE.md instructs Claude to get `ALLOWED_AGENT_IDS` set before anything is deployed, and not to skip the part of the setup called "What the token can reach".

**How the check is triggered.** Each tool is registered with a zod schema and a scope, which is `"agent"`, `"session"` or `"listing"`. The `ALLOWED_AGENT_IDS` check is run by that scope. A mismatch is caught at registration, which throws an error when the scope and the schema disagree.

**The listing case.** Tools with the `"listing"` scope take no ID as input. Such a tool must filter its own results, following the pattern of `listAgents`. Anyone writing a new listing tool is responsible for including that filtering.

**Deliberate omissions.** The tool set leaves out destructive operations and secrets by design. The list of what is not exposed is kept as a table in `skill.md`, and CLAUDE.md points to that table in its guidance on adding tools.